**I'm new to Claude Code, and it opened with a "Settings Error" dialog. What does that mean, and what are my choices?**

A Settings Error means that one of your user, project, or local settings files contains invalid JSON or a value that the settings schema rejects. Those files are `~/.claude/settings.json`, `.claude/settings.json`, and `.claude/settings.local.json`. They are strict JSON, so a `//` comment or a trailing comma is enough to trigger it.

Claude Code shows the dialog at the start of an interactive session and offers three options: fix the file with Claude's help, exit, or continue without the broken settings. If you continue, `/status` shows the affected files and `claude doctor` describes each error.